After a first-run dashboard is created, the person should be looking at the dashboard and not at the Open work page, so the skill ends with `open` on the new page. Before that it publishes the HTML file with `capabilities: {db: {}}` and the fixed `title`, and records the returned URL on the `## Dashboards` line. Locating an existing dashboard starts from that line and then tries `list` with an exact title match. The `list` and publish calls use the `Artifact` tool, as specified in Anthropic's Claude for Manufacturing plugin.